Model IDs that begin with `anthropic.` are the form used when calling Claude in Amazon Bedrock. Which features work there, and in which regions, is a matter of that platform's own documentation. The SDK client that makes these calls is `AnthropicBedrockMantle`. It should not be confused with `AnthropicBedrock`, which belongs to the legacy `bedrock-runtime` integration.